**Q: We keep agent sessions open for a long time and use MCP servers that are proxied through claude.ai. If the stream to one of them aborts partway through, do we have to restart the session to get it back?**

A restart isn't required on version 0.2.119 or later of the Claude Agent SDK for TypeScript. That release made long-running SDK sessions reconnect claude.ai-proxied MCP (Model Context Protocol) servers after a transport-stream abort.

Note the scope of the change: it concerned MCP servers proxied through claude.ai, in long-running SDK sessions, after an abort of the transport stream. If your project runs an earlier release, upgrade to 0.2.119 or later to get the reconnection.